Several folders deep is a valid destination for a file in a Claude Managed Agents (beta) sandbox, and the developer does not have to build those folders first. A test fixture meant for `/mnt/session/uploads/tests/fixtures/sample.json` only needs its location stated on the file resource, because missing parent directories are created automatically. That location is the nested `mount_path` in this Python entry:

```python
{"type": "file", "file_id": "file_abc123", "mount_path": "/tests/fixtures/sample.json"}
```